Tracing a family tree can take Claude many web searches. A genealogy site receives a response that stops with `pause_turn`, and its last block is a search with no answer. The developer starts writing code to supply one.

No answer is owed. On the Claude API, a paused turn can end on a `server_tool_use` block that Anthropic has not run yet, but it never leaves a client `tool_use` block waiting. The content goes back unchanged, with the same tools. In Python:

```python
if response.stop_reason == "pause_turn":
    messages.append({"role": "assistant", "content": response.content})
    response = client.messages.create(
        model="claude-opus-5-6", max_tokens=4096, tools=tools, messages=messages
    )
```

A continued turn can pause again, so cap the repeats. Send back a `container` ID if the response has one. Requests that enable Resumable Messages, in beta, continue with the resumption token.